**Before I let a stranger into my house: I've heard the tradespeople that Claude finds through Checkatrade are background-checked. True?**

That is what the Checkatrade plugin's listing in the Claude marketplace claims. It says, "Every tradesperson is background-checked and rated by real customers, so you can hire with confidence." The statement has two parts, a background check and ratings from real customers, and the listing applies both to every tradesperson in the network. It is the listing's own claim about the network. When Claude returns local results through the plugin, they show star ratings, review counts and Checkatrade badges, plus direct profile links, so you can look at the ratings yourself when comparing trades.